Whether a Redshift column accepts nulls is reported by the Redshift Data API as a number, `0` meaning NOT NULL and `1` the alternative, in a field called `nullable`. The column's type appears in `typeName` under its Redshift/Postgres name. Anthropic's claude-tag-plugins redshift-api skill lists those names as `int2`, `int4`, `int8`, `float4`, `float8`, `numeric`, `varchar`, `bpchar`, `text`, `bool`, `date`, `time`, `timetz`, `timestamp`, `timestamptz`, `super`, `geometry`, `hllsketch` and `varbyte`. Both fields belong to the `ColumnMetadata` object, as in `{"name": "id", "typeName": "int8", "nullable": 0, ...}`.